Years ago, a property-management firm wrote its tenant-message sorter against the OpenAI SDK, and the sorter now sends its requests to Claude through that same client. Nobody wants to rewrite it just to get visibility into latency and token spend.

OpenTelemetry API tracing on Claude Platform suits this case because it covers any client, and that includes the OpenAI SDK. SDK tracing would miss the sorter, since it covers only clients that use the Anthropic SDK. To set up API tracing, someone adds a destination in the Claude Console or with the Admin API. That person needs the Admin permission.

The firm should also confirm its platform. API tracing is supported on the Claude API, Claude Platform on AWS, and Claude Models on Google Cloud (Anthropic managed).